**Memory store limits in Claude Managed Agents**

Memory stores in Claude Managed Agents, the workspace-scoped text collections that persist across sessions, have three limits. A single memory can be at most 100 kB, which is about 25k tokens. One store holds up to 10,000 memories. One session can attach up to 8 stores. The `cma-primitives.md` inventory in Anthropic's launch-your-agent repository recommends using many small, focused files and several scoped stores, giving per-user stores and a shared read-only reference store as examples.